Every Friday, a training coordinator at a regional bank emails colleagues to ask how often they opened Cowork that week. Her administrator can replace the survey with the List User Activity endpoint, open to Claude Enterprise organizations through an API key with the `read:analytics` scope.

```
GET /v1/organizations/analytics/users?starting_date=2026-09-07&ending_date=2026-09-12
```

The end date is exclusive. In each row, `cowork_metrics.message_count` gives messages sent in Cowork sessions and `cowork_metrics.skills_used_count` gives total skill invocations. Two more fields count unique items: `distinct_session_count` for Cowork sessions and `distinct_skills_used_count` for different skills used. Because this request covers a date range, those two distinct counts are approximate, with typical error under 2%. They are also null on aggregated rows where a distinct count cannot be computed.